**Writing a test for our token endpoint. Which JSON should it expect after we accept a workload authorization grant from Claude Managed Agents?**

A body like the following is a valid fixture:

```json
{
  "access_token": "eyJhbGciOiJSUzI1NiIs...",
  "token_type": "Bearer",
  "expires_in": 300,
  "scope": "tickets:read"
}
```

Here `access_token` is the token your authorization server issues, with its audience restricted to the request's `resource` value, and `token_type` is `Bearer`. The `300` and `tickets:read` values are examples, but `expires_in` itself must always be present so that Anthropic can renew the token in time. Have the test also assert that no refresh token appears, because Anthropic renews by signing a new grant (the short-lived JWT that identifies the agent). These grants are in beta and available by request.